**Which similarity library should I add to score Voyage AI embeddings against a query in Python?**

NumPy is enough. Take the dot product of the document vectors with the query vector, then ask for the position of the largest score:

```python
import numpy as np
import voyageai

vo = voyageai.Client()
doc_embds = vo.embed(documents, model="voyage-4", input_type="document").embeddings
query_embd = vo.embed([query], model="voyage-4", input_type="query").embeddings[0]

similarities = np.dot(doc_embds, query_embd)
retrieved_id = np.argmax(similarities)
print(documents[retrieved_id])
```

In this snippet `documents` is a list of strings and `query` is one string. The `similarities` array holds a score per document, and `np.argmax` returns the index of the best match. Those scores are already cosine similarities, because Voyage AI normalizes its embeddings to length 1, which makes the dot product and cosine similarity identical.